**Outside context and repeatable tasks in Word**

Two needs can come up while drafting in Microsoft Word: bringing in context that lives outside the file, and handling a task by a recipe that can be reused. The first is met by connectors and the second by Skills. Both are supported in Claude for Word, Anthropic's Word add-in for people on Pro, Max, Team, and Enterprise plans.